Why would a grant maker build its own software, and why offer it to other funders? A reporter covering charitable giving has that question after hearing about Grant Guardian, a tool for reviewing nonprofit finances before grants are awarded. The Patrick J. McGovern Foundation's Claude Enterprise case study explains that the foundation met the problems of this review, known as financial due diligence, in its own grant making. Nick Cain, its Vice President of Strategy & Innovation, described documents arriving in different formats and the risk of transcribing numbers incorrectly. The foundation also had unusual means, as one of only a few private foundations with an in-house team of engineers and data scientists. It decided to build a solution for the whole philanthropic sector and chose Claude to do it.